A height of zero is what makes a PowerPoint line shape run horizontally, and a width of 12700 EMUs (the measuring unit of PowerPoint XML) makes its stroke 1 point thick. These two settings look like this in XML:

```xml
<a:ext cx="5000000" cy="0"/>
```

```xml
<a:ln w="12700">
  <a:solidFill>
    <a:srgbClr val="E67E22"/>
  </a:solidFill>
  <a:prstDash val="dash"/>
</a:ln>
```

Anyone reusing the pattern is expected to swap the color value `E67E22` for a brand color from their own template, since it is only a placeholder. Both fragments come from the dashed-line example in the pitch-deck skill's PowerPoint XML reference, within the Pitch Agent plugin of the anthropics/financial-services repository.